Before any subagent is merged or folded into a single agent loop, Anthropic's single-agent-loop-kit has the existing multi-agent system surveyed without edits. Claude locates all the agents, records a description of each and assigns each one a verdict, leaving the code untouched throughout. That read-only survey is Step 0 (Audit) of the kit's skill, defined in `skill/steps/00-audit.md` in the GitHub repository anthropics/single-agent-loop-kit, which is published as a reference implementation that is not maintained.